**How to build an Agent Skill and install it in Claude Code**

An Agent Skill is an organized folder of instructions, scripts and resources, built around a file named SKILL.md, that an agent discovers and loads on demand to do specialized work. Anthropic's article "Building agents with Agent Skills" breaks the job of creating one into five steps.

1. **Identify a task you repeat.** That task becomes the subject of the skill.
2. **Write SKILL.md.** The file holds a name, a description of what the skill does and when to use it, and step-by-step instructions.
3. **Add scripts and reference files.** Include the ones that the instructions point to.
4. **Install the skill.** In Claude Code, installing means placing the folder in one of two directories. A personal skill goes here:

```
~/.claude/skills/
```

A project skill goes here:

```
.claude/skills/
```

5. **Test it on real tasks.** If the skill doesn't trigger, Anthropic's advice is to refine its description.

The last step leads back to the second. Anthropic lists dependence on a well-written description as the trade-off of skills, so the description written in step 2 is the text to revise when a test in step 5 shows that the skill did not trigger.

Two Anthropic resources support this work. The skill-creator skill, found in Anthropic's public skills repository, can guide you through the five steps. The guide titled "Skill authoring best practices" covers what makes a skill work well.